Section 8.2 of the clinical trial protocol template in the anthropics/healthcare clinical-trial-protocol skill says the assessment of adverse events should describe provisions for follow-up of ongoing AEs/SAEs, meaning adverse events and serious adverse events. For the assessment of study intervention adherence, a writer may instead refer to Section 6.4, Study Intervention Compliance. Section 8.2 should also include a discussion of the results of any study-specific procedures that will be provided to participants, such as radiographic or other imaging or laboratory evaluations.